**Code review: a runbook entry for a Claude Enterprise MCP tunnel install**

A teammate submitted this entry for a Helm install of the MCP tunnel stack named `tunnel-east`, which uses the setup token certificate option:

```bash
# Read server certificate expiry for tunnel-east.
# Renewal is automatic; the same applies to our kubectl apply install.
kubectl -n mcp-tunnel get secret mcp-tunnel -o jsonpath='{.data.tls\.crt}' | base64 -d |
  openssl x509 -noout -enddate
```

**Comment 1: wrong name.** The command is the correct way to read the end date, but it is written for the default name. Standard Helm commands assume `values.yaml` and `mcp-tunnel`, and an install with another name substitutes its own in every step and command. Change it to:

```bash
kubectl -n tunnel-east get secret tunnel-east -o jsonpath='{.data.tls\.crt}' | base64 -d |
  openssl x509 -noout -enddate
```

**Comment 2: the second comment line is incorrect.** Installs done with `kubectl apply` (including Kustomize), like Argo CD installs, do follow Helm instructions wherever their tool has none of its own. However, every `kubectl apply` install uses the "Your own server certificate" option. On that install we set the expiry dates for the server certificate and its certificate authority (CA), we renew the certificate, and we replace the CA. Give it a separate entry with reminders for both dates and remove the claim about automatic renewal.

**Comment 3: add a note on changes.** New routes and settings are deployed by applying a change. The runbook should record that if this Helm install must run at the tunnel client limit, its rollout strategy needs changing.